A hobbyist who hosts a weekly Zoom book club wants to try a speech model running on his own machine, and he is fine with text appearing in chunks instead of word by word.

The local Whisper example in the RTMS skill of the partner-built Zoom plugin for Claude works that way. It loads `new Whisper("base.en")` from `whisper-node` and transcribes in batches rather than streaming:

```javascript
import { Whisper } from "whisper-node";

const whisper = new Whisper("base.en");
let audioBuffer = Buffer.alloc(0);
const BUFFER_SIZE = 16000 * 10; // 10 seconds at 16kHz

client.onAudioData(async (buffer, timestamp, metadata) => {
  audioBuffer = Buffer.concat([audioBuffer, buffer]);
  if (audioBuffer.length >= BUFFER_SIZE) {
    const transcript = await whisper.transcribe(audioBuffer);
    console.log(`[Whisper]: ${transcript}`);
    audioBuffer = Buffer.alloc(0);
  }
});
```

Audio from the `@zoom/rtms` client accumulates through `Buffer.concat`. When the length reaches `BUFFER_SIZE`, which the code comment describes as 10 seconds at 16kHz, `whisper.transcribe(audioBuffer)` runs and `Buffer.alloc(0)` resets the buffer.